# Design note: a session overview table built on List Sessions (Amazon Bedrock)

**Goal.** An internal page shows one row per Managed Agents session on Amazon Bedrock, filled from the beta List Sessions endpoint without a further request per row.

**Available columns.** Each item in the response's `data` array offers the fields `id`, `agent`, `archived_at`, `created_at`, `created_by_me`, `resource_arn`, `resources`, `status`, `title`, `type`, `updated_at` and `usage`. The table omits `type`, since its value is `"session"` on every row.

| Column | Field | Handling |
|---|---|---|
| Name | `title` | Null until set, so fall back to `id` |
| Agent | `agent` | Show `id` and `version` |
| State | `status`, `archived_at` | A null `archived_at` means not archived |
| Mine | `created_by_me` | True when the caller created the session |
| Tokens in and out | `usage` | Two counters; the object may be null |

**Token columns.** The listed `usage` object is cumulative across all turns and has exactly two possible members, `input_tokens` and `output_tokens`. A row may therefore read `{"input_tokens": 0, "output_tokens": 0}`. The table gets two token columns and no finer breakdown.

**Navigation.** A 200 response places `next_page` and `prev_page` beside `data`. These opaque cursors carry the prefix `page_` and map onto Next and Previous buttons: a click sends the cursor as the `page` query parameter. Previous is disabled when `prev_page` is null or omitted, which happens on the first page, and Next is disabled when `next_page` is null or omitted.

**Detail view.** The session's copy of the agent and its full resources are absent from list items, so opening a row retrieves that session.